To register, renew or transfer a domain, an AI agent calls `register_domain`, `renew_domain` or `transfer_domain`. Changing auto-renewal, nameservers or contacts is done with `update_auto_renew`, `update_nameservers` or `update_contacts`. These six tools are among those that make changes in the official Porkbun MCP server, which the Claude marketplace lists as the Porkbun plugin.